**Our designers and PMs all grade competitors differently. Can Claude Cowork help us line up?**

*At the quarterly review the numbers never match, because everyone brings their own scale. I've already turned my own audit into a skill called `/heuristic-audit`.*

Share that skill with your teammates. A custom `/heuristic-audit` skill, saved from a competitive audit task in Claude Cowork after you've told Claude your rules, carries your rubric, your severity scale and your steal/avoid framing, meaning the way you call out patterns worth stealing and patterns to avoid. When every designer and PM uses it, they score competitors the same way, and the quarterly review compares like with like.